# Code review: a `WorktreeCreate` hook for an SVN project

A teammate working in an SVN checkout ran `claude --worktree` and Claude Code answered `Can only use --worktree in a git repository`. That error appears when the directory isn't a git checkout and no `WorktreeCreate` hook is active. For another version control system, the fix is to set up the hook the message suggests, so this `settings.json` change was proposed:

```json
{
  "hooks": {
    "WorktreeCreate": [
      {
        "hooks": [
          {
            "type": "command",
            "command": "bash -c 'NAME=$(jq -r .name); DIR=\"/srv/tools/checkouts/$NAME\"; svn checkout https://svn.example.com/repo/trunk \"$DIR\" >&2 && echo \"$DIR\"'"
          }
        ]
      }
    ]
  }
}
```

**Comment 1: the approach is right.** The hook replaces the default git creation logic. The alternatives suit other cases: `git init` plus a first commit is for a folder with no version control, and dropping `--worktree` means working in the directory directly.

**Comment 2 (blocking): `DIR` sits inside a git repository.** On our machines `/srv/tools` is a git repository. The new directory has no git metadata of its own, and such a directory passes Claude Code's identity check only when no git repository contains it. Here git would resolve it to the `/srv/tools` checkout, and Claude Code would refuse it with `git resolves its working tree to`. Move it outside any repository, for example `DIR=\"$HOME/.claude/worktrees/$NAME\"`, provided no git repository contains that path.

**Comment 3: keep the returned path specific.** If the hook returned a parent of the main checkout, such as the home directory itself, the refusal would say `it contains the protected checkout`. That directory must not be deleted. The remedy is to change the path the hook returns, or the `EnterWorktree` target when that tool supplied it, so the worktree doesn't contain the checkout.